**Q: My follow-up request to the Claude Messages API didn't reuse the prompt cache the way I expected. Can the response tell me why?**

Yes, if the request supplied `diagnostics`. The message returned by POST `/v1/messages` has a `diagnostics` field, and its `cache_miss_reason` explains why the prompt cache could not fully reuse the prefix of the earlier request named by `diagnostics.previous_message_id`. The reason's `type` is one of six values: `model_changed`, `system_changed`, `tools_changed`, `messages_changed`, `previous_message_not_found` or `unavailable`.

Two kinds of null mean different things. `diagnostics` itself is null when the request didn't supply it or when no cache divergence was detected. A null `cache_miss_reason` means the diagnosis is still pending, because the response was serialized before the background comparison finished.